# Five mistaken beliefs about Claude in Amazon Bedrock

Claude in Amazon Bedrock serves the Messages API on the `bedrock-mantle` endpoint. A second endpoint, `bedrock-runtime`, offers the `InvokeModel` and `Converse` APIs. Each claim below is wrong.

**"Both Bedrock endpoints carry the same Claude models."** Their lineups differ. When a model is missing from `bedrock-mantle`, look for it on `bedrock-runtime`. AWS publishes a page titled "Endpoint availability by models" that maps models to endpoints.

**"If Claude Fable 5.1 is on `bedrock-mantle`, Claude Fable 5.2 must be too."** Fable 5.2 is exclusive to `bedrock-runtime`. The Fable versions on `bedrock-mantle` are 5.1 (`anthropic.claude-fable-5-1`) and 5 (`anthropic.claude-fable-5`), both with open access.

**"An active Mythos model is open to everyone."** Claude Mythos 5.1 (`anthropic.claude-mythos-5-1`) and Claude Mythos 5 (`anthropic.claude-mythos-5`) are active on `bedrock-mantle`, yet their availability is limited and verification is required. Claude Mythos 5.2 is found only on `bedrock-runtime`.

**"The SDK's base URL is the full request URL."** Requests go to `/anthropic/v1/messages`, but the standard `Anthropic` client takes the shorter `https://bedrock-mantle.{region}.api.aws/anthropic`. The settings are named as follows:

| Language | URL setting | Bearer token setting |
| --- | --- | --- |
| Python, Ruby | `base_url` | `api_key` |
| TypeScript | `baseURL` | `apiKey` |
| PHP (`Anthropic\Client`) | `baseUrl` | `apiKey` |

**"Once pointed at Bedrock, the standard client signs with AWS credentials."** It handles bearer-token authentication and nothing else. SigV4, the AWS signing scheme, calls for the Mantle client, `AnthropicBedrockMantle` in Python and TypeScript.